Getting a one-sentence takeaway from a dense PDF, checking a claim before a meeting and catching up on a long Slack thread are all quick, in-flow tasks. So are a single question, a rewrite and a short brainstorm. For work of this kind, Anthropic's guide on deploying Claude across an organization points to Chat rather than Claude Cowork or Claude Code, because it is conversational, fast and requires no setup.